**How often does `session.usage` fire?**

*Managed Agents stream. What's the interval on `session.usage`? Nothing showed up during a long run.*

There is no interval. In Claude Managed Agents (beta), the `session.usage` event, which carries a session's cumulative usage snapshot, is tied to idle transitions and not to a timer. It is emitted in two situations:

- Immediately before the session goes idle. This happens whatever the stop reason is.
- When a thread pauses at a session budget, the spend cap that you can set on a session.

A long stretch of work with neither of those moments produces no `session.usage` event, so silence on the stream mid-run is normal. Expect the snapshot just ahead of the session going idle.